A real estate brokerage logs which kind of app agents use with Claude. One agent insists she works from her phone all day, yet her rows say browser.

The log comes from `source.client` in Inference hooks frames, which Anthropic sends to a Claude Enterprise organization's AI security server. The field has five known values: `"mobile"` for an app on a phone or tablet, `"desktop"` for a desktop app, `"web"` for a page in a browser, `"cli"` for a command-line tool, and `"ide"` for a code editor extension. A phone's browser counts as `"web"`, which explains her rows.

New values might appear, and an unrecognized one should be treated as `null`. In Python:

```python
client = frame["source"].get("client")
if client not in ("mobile", "desktop", "web", "cli", "ide"):
    client = None
```

The value is advisory, since Anthropic doesn't verify what apps report.